The last `fallback` block in a streamed response holds the name of the model that answered, in its `to.model` field. This matters for server-side fallback, the Claude API beta that retries a refused request on another model. When the switch happens partway through a stream, `message_start` has already gone out naming the requested model, so it doesn't reflect the fallback.